A history teacher with a Claude Pro subscription has hit a problem in the app and cannot see where to report it. The support messenger, built into Claude, is the place, and it starts with Fin, Anthropic's AI support bot.

1. Log in to the Claude account.
2. Click your initials or name in the lower left corner, select "Help," then "Get help."
3. Search the help resources, or click "Send us a message" to chat with Fin.
4. Click "Accept," then select the issue from the available options.
5. Provide additional details if prompted.

If the issue needs more investigation or input from the human Product Support team, Fin passes it along. The team's reply appears in the same conversation, and a copy goes to the email address on the teacher's Claude account.